Rate limit IDs, the `rate_limit_id` values that name a rate limit group in Claude's Rate Limits API (Admin API), differ among organizations. An ID like `rlt_016qriyigbdebqkzhMujdHkX` read from one organization therefore shouldn't be assumed valid for another. Tooling that manages more than one organization looks each group's ID up in every one of them, using the `id` field on the organization endpoint's entries or the `rate_limit_id` field on the workspace list endpoint's entries.